**In two groups at once**

Sofia, a product designer, belongs to her company's all-staff group and has just joined a second group for people trying Cowork. The second group's role grants Cowork and nothing else. She asks her admin whether she is about to lose web search and projects.

She isn't. Permissions from custom roles in Claude Enterprise are additive, which means a base role and an additive role combine cleanly with no conflict between them. Sofia's "Standard Access" role supplies web search, memory and projects, and the "Cowork Enabled" role layers Cowork on top.

Her admin therefore has no need to copy the base features into the Cowork role. Each capability still has to be on at the organization level as well, since both settings are required for access.